Understanding what a good investigation looks like, and then gradually passing that judgment to an AI agent, was the thread running through a build of roughly four stages. Engineers began by becoming experts themselves. They then prototyped in Claude Code, moved to the Claude Agent SDK as a production-grade harness, and set up a tight iteration loop driven by evals. Anthropic's July 22, 2026 article reports this as the path that the cybersecurity company Outtake took to create its Recon Agent.